"Today's AI is the worst you'll ever use" is the mindset that Claude Academy recommends starting with if a leader focuses on only one of the seven in its tutorial "Building AI-fluent organizations." People who truly believe it keep coming back to retest old assumptions and try new things. Where the belief hasn't taken hold, ideas about what AI is capable of get frozen in time, and innovation stalls.